Which path prefix holds Safety Case files when Enterprise Frontier Safeguards (EFS, beta) uses a bucket in your own cloud account? They all go under one folder, and your Anthropic organization ID is its name. A case file, for example, appears at `<organization ID>/review-cases/<id>.json`, and a response file belongs at `<organization ID>/review-responses/<case_id>.json`. With EFS, your own team reviews Safety Cases, so the organization-ID folder is the one its members work in.